A property-management app receives a steady stream of tenant messages. Each one must be sorted into plumbing, electrical or billing, have the unit number pulled out, and be sent to the right team within seconds. The developer needs a model and a starting configuration.

Claude Haiku 5.5 is intended for high-volume, latency-sensitive jobs such as classification, extraction and routing. Its main tuning control is effort (`output_config.effort` in the Messages API), which sets how much the model thinks and, through that, its quality, latency and cost. All five levels are supported: `low`, `medium`, `high`, `xhigh` and `max`. The default is `medium`, which is the recommended start for most work on this model, agentic coding included.

```python
client = anthropic.Anthropic()

response = client.messages.create(
    model="claude-haiku-5-5",
    max_tokens=4096,
    messages=[{"role": "user", "content": "Categorize: 'Sink leaking in 4B'"}],
    output_config={"effort": "medium"},
)
```

This call is written with the Python SDK.